# Briefing: Who Built Military and Veteran Family Assistant and What It Gives Claude

**Subject.** Military and Veteran Family Assistant is a Claude marketplace connector for military and veteran families.

**Partner.** Blue Star Families (https://bluestarfam.org/) was the partner in building the connector. The connector itself is not the VA, and it is not the military.

**Status.** The connector is currently a pilot. Hampton Roads, a region of Virginia, is the area with local resources, and the connector also includes programs that families can use wherever they are.

**Tools.** Three tools come with the connector:

- `get_program`
- `search_programs`
- `start_here`

The connector as a whole does nothing beyond looking information up.

**Notes from the builders.** The team that built the connector wrote notes for Claude. Loading them is the first thing Claude does when someone asks for the sort of help the connector offers, such as help with child care or with jobs and training. A user who is curious about the notes can ask Claude what is in them.

**Access.** There is no charge for the connector, and a user does not have to sign in to use it.

**What a family receives.** Working from a reviewed list of programs, the connector indicates a starting point and explains how each program can be reached.